**Why an unsent draft changed after opening a link**

A Claude Desktop user who opens a link to a new SSH session may find their unsent text replaced by a different prompt. That prompt waits in the box and goes nowhere until the user sends it. The text came from the link's author, who URL-encoded it, for example as `Investigate%20the%20failed%20deploy`, and attached it to a `claude://code/new` SSH link. The optional parameter responsible is `q`, available with SSH links in Claude Desktop v2.110.0 or later.